**Sample values that aren't yours**

Code copied from a Linked billing example (beta; billing Claude API requests to customers' organizations) still carries the example app's values until two of them are changed. This holds for every sample, regardless of tool. Open the app's page in the Claude Console and copy over what it shows in place of the sample's entries: the app's client ID and its redirect URI.